# Design note: consistent review drafts across an engineering org with Claude Cowork

**Goal.** Managers should arrive at calibration with performance review drafts that can be compared, and those drafts should be ready before review season opens.

**One ladder.** Claude Cowork maps each draft to an organization's levels and competencies when it is given that organization's review framework, so the framework is the common input.

**One skill.** The `/performance-review` skill comes from the Human Resources plugin for Claude Cowork. After a manager customizes it, the skill holds that manager's career framework, evidence sources and tone. Sharing this version with teammates puts every manager in the org on the same ladder, which makes calibration an apples-to-apples comparison.

**Timing.** A recurring task removes the need to start the drafts by hand. It is created either by typing `/schedule` or by opening Scheduled in the Cowork sidebar:

```text
/schedule Every Monday at 9am, if a new quarter folder exists under Reviews, run /performance-review for everyone in team-roster.md and write each draft to Reviews/<quarter>/<name>.md.
```

The task checks each Monday at 9am and drafts reviews only if a new quarter folder exists under Reviews. In that case it runs the skill for each person in `team-roster.md` and writes one evidence-linked file per person into the folder for that quarter.

**Out of scope.** This workflow covers individual reviews. Reports on headcount, attrition, diversity or org health come from a different skill in the same plugin, `/people-report`.